**The `App` constructor in ext-apps**

`App`, the browser-side class of `@modelcontextprotocol/ext-apps`, takes three arguments when an MCP app widget (an interactive UI rendered inline in chat) constructs it. The first is an object with the widget's name and version, the second holds capabilities, and the third holds options. Anthropic's `build-mcp-app` skill, in the `mcp-server-dev` plugin, shows this form, where "MyWidget" is a placeholder name:

```js
const app = new App(
  { name: "MyWidget", version: "1.0.0" },
  {},                       // capabilities
  { autoResize: true },     // options
);
```